**Giving a Zoom Room numbers and calling plans**

Assigning phone numbers or calling plans to a Zoom Room uses a `write` scope, and taking them away uses a `delete` scope. The Zoom plugin in Anthropic's knowledge-work-plugins repository lists these Zoom Phone granular OAuth scopes in `granular-scopes.md`, always with a suffix and never plain. The first two lines below cover assigning and removing phone numbers; the last two cover assigning and removing calling plans.

```
phone:write:room_phone_number:admin    phone:write:room_phone_number:master
phone:delete:room_phone_number:admin   phone:delete:room_phone_number:master
phone:write:room_calling_plan:admin    phone:write:room_calling_plan:master
phone:delete:room_calling_plan:admin   phone:delete:room_calling_plan:master
```